**Inspecting Claude Desktop's MCP servers without changing any server list**

Importing another client's MCP servers into the MCP Inspector merges them into its catalog (the writable server list). To avoid touching the catalog at all, start the Inspector directly against the foreign file:

```bash
mcp-inspector --config ~/Library/Application\ Support/Claude/claude_desktop_config.json
```

The client's file is also safe, since the Inspector serves it exactly as it is, with no writing, seeding or migration. That read-only guarantee comes from the `--config` flag.